Five repositories went into one request from a drone-mapping company's admin tool, four valid and one outside the GitHub App's reach. Afterward Claude had gained none of them.

Update Bundle Repositories in the Claude Tag API (beta, for Claude Enterprise organizations only) is all or nothing: if it refuses any entry, it stores nothing in the Bundle. Each added entry must be in a connected GitHub organization, and if it names one repository, the GitHub App must reach that repository.

"Added" is broader than it sounds. It covers any entry that a current read doesn't return in the same list. Narrowing `acme/*` to `acme/api` adds an entry, and so does sending a name that only an earlier read returned. The team can drop the unreachable repository or bring it into the App's installation, then resend the complete list.